# From Obstacle to Written Plan: The Problem Inversion Sequence

`07-problem-inversion.md` is Skill 7, Problem Inversion Strategies ("Turn It On Its Head"), a reference file in the scientific-problem-selection skill of the Bio-Research plugin in Anthropic's knowledge-work-plugins GitHub repository. It tells stuck researchers to try inverting a problem rather than pushing harder on the same approach. Its workflow runs through four phases and ends in a written analysis.

**Phase 1: Identify the obstacle.** The researcher describes the blocker and assigns it a type (technical, biological, competitive or interpretive) and a severity (run-of-mill, existential or end-stage).

**Phase 2: Select a strategy.** A mid-project technical barrier points to Strategy 1, unfixing parameters. An original goal that cannot be achieved points to Strategy 2, a comparable goal. Data in hand with unclear meaning points to Strategy 3, answer seeking question.

**Phase 3: Apply the strategy.** The researcher works through the relevant framework for the specific situation.

**Phase 4: Evaluate alternatives.** Every alternative generated is weighed on scientific value, feasibility, timeline, impact relative to the original plan, and whether the researcher still holds an edge.

**Output: the Problem Inversion Analysis.** This document has three pages. Page 1 sets out the current situation: the obstacle, its root cause, the original plan and current capability. Page 2 applies the three strategies. Page 3 presents the recommended path, covering the selected strategy, the new direction, why it is better, the communication approach and a new timeline. The argument for the new direction should go beyond "it works" to "it's more interesting".